A sailing-charter company's booking assistant assembles every Claude prompt from a fleet catalogue updated each season, a harbour notice rewritten each morning, and the customer's question. The developer wants to decide personally where the reusable material ends.

Explicit cache breakpoints, the higher-control form of prompt caching in the Messages API, give that choice. A breakpoint is a `cache_control` field attached to one content block, and it marks the end of a prefix to cache. The approach suits sections that change at different rates, and any case needing exact control over what is cached. With the slower-changing catalogue first, a new notice leaves the prefix ending at the catalogue unchanged:

```json
"system": [
  { "type": "text", "text": "Fleet catalogue...", "cache_control": { "type": "ephemeral" } },
  { "type": "text", "text": "Today's harbour notice...", "cache_control": { "type": "ephemeral" } }
]
```

A request has 4 breakpoint slots.